`anthropic-beta` and `anthropic-version` are the two headers defined for the Claude API's Update External Storage endpoint, which renames an External Storage bucket or clears its name. `anthropic-beta` is an array of beta names, and `anthropic-version` is an optional string. Example requests, both to `api.anthropic.com` and through Claude Platform on AWS, send these values:

```
anthropic-version: 2026-10-21
anthropic-beta: efs-2026-10-01
```